**400 errors and ordering when answering MCP elicitations on Amazon Bedrock**

No tool call happens when an `accept` answer is followed by a `user.interrupt` that reaches the thread, because a Managed Agents session (beta) on Amazon Bedrock processes events in the order they were sent. Interrupts and further elicitation answers are the only events allowed alongside an answer. Adding anything else, such as a `user.message`, brings a 400 error, as does sending an answer to a service without MCP elicitation support. These rules govern any Send Events request that includes a `user.mcp_elicitation_response` event.